After a spring cleanup, an administrator at an architecture firm is asked what happened to an agent deployment that a colleague can no longer find. One person remembers archiving it, and another thinks it was deleted. The Claude API's compliance activity feed settles the question because `GET /v1/compliance/activities` records the two actions as separate activity types. Archiving an agent deployment on the API platform appears as `platform_agent_deployment_archived`, while deleting one from the API platform appears as `platform_agent_deployment_deleted`.

The administrator passes both names in the `activity_types[]` filter and looks through the results for the `deployment_id` in question, a value such as "depl_01HX...". The activity's type tells which action took place. A filter on only one of the two types would leave out the other action.